An atomic increment of a loop counter stored in frontmatter can be done in two steps: produce the new version in a separate file, then swap it in. The substitution `sed "s/^iteration: .*/iteration: $NEXT_ITERATION/"` rewrites the `iteration` line, its output goes to `${RALPH_STATE_FILE}.tmp.$$`, and `mv` replaces the state file with that temp file. The ralph-loop plugin for Claude Code does this in `hooks/stop-hook.sh` each time it continues the loop recorded in `.claude/ralph-loop.local.md`.